**Q: Our team uses hubs in Box a lot. Does the Box connector for Claude have any tools for those, or for tasks?**

It has tools for both. For Box hubs, the connector's tool list includes `list_hubs`, `get_hub_details` and `get_hub_items`, and its question-answering tools include `ai_qa_hub`. For tasks, there is `list_tasks`. The Box connector for Claude also lists a tool named `who_am_i`. Administrators manage which of the connector's tools are available, and existing Box permissions and governance controls apply.